Because the container needs the `research_agent/` and `utils/` folders as well as `hosting/`, the Docker build for Anthropic's claude-cookbooks research agent uses their parent directory as its context, not `hosting/` itself. After `cd claude_agent_sdk/`, the following command reads `hosting/Dockerfile` and tags the resulting image `research-agent`.

```bash
docker build -f hosting/Dockerfile -t research-agent .
```